If describing a one-off action takes longer than performing it, as with a single click, a quick edit or a simple copy-paste, the person should just do it. The same goes for a highly subjective decision that needs nuanced judgment, and for an activity whose point is to learn by doing, like exploring a new tool. These are the cases where delegating to Claude in Chrome, the browser extension on paid plans, is not the better option.